Keep a copy of the outgoing request body if you want to trace a dropped Claude thinking block back to its place in the conversation. The Messages API identifies the block by position in the `messages` array that you submitted: `messages.7.content.0` is content item 0 of the message at index 7. That locator is the `path` key of an `input_transformations` entry (beta header `thinking-binding-controls-2026-08-01`). Every entry covers one block and also has a `type`, such as `thinking_dropped`, and a `reason`, such as `prefix_binding_mismatch`.